Imagine a Claude API response from `computer_toolset_20260801` that asks for `left_click`, `type` and `screenshot`, where the click works and the typing fails. The application leaves the screenshot untaken, yet its next `user` message holds three `tool_result` blocks, one for each call, including the skipped one. The click is acknowledged as usual, for example with `OK`. The typing step gets text explaining the problem, and its result is flagged with `is_error: true`.